Each of the dozen shell scripts behind a podcast's show-notes pipeline has the Claude API key pasted into it. When the producer who wrote them switches to a different key, he has to edit every file by hand.

For cURL calls to the Claude API, the key goes in an environment variable named `ANTHROPIC_API_KEY`, and each request sends it in the `x-api-key` header. He sets the variable in his shell:

```bash
export ANTHROPIC_API_KEY="your-api-key"
```

Every script then refers to the variable in place of the literal key:

```bash
curl https://api.anthropic.com/v1/messages \
  -H "Content-Type: application/json" \
  -H "x-api-key: $ANTHROPIC_API_KEY" \
  -H "anthropic-version: 2026-10-21" \
  -d '{"model":"claude-opus-5-6","max_tokens":16000,"messages":[{"role":"user","content":"Write show notes for an episode about beekeeping."}]}'
```

The shell fills in `$ANTHROPIC_API_KEY` when the command runs, so changing the key now means changing one `export` line.